A travel-itinerary service wants to store an identifier from the HTTP headers next to each itinerary that Claude writes. The developer couldn't see how to get headers from the message object, so she started rewriting the call with a bare HTTP library.

The Anthropic Python SDK exposes the raw HTTP response through `.with_raw_response`, a property available on a resource such as `client.messages` and on the client itself. Calling a method through it gives access to headers and other metadata.

```python
from anthropic import Anthropic

client = Anthropic()

response = client.messages.with_raw_response.create(
    max_tokens=1024,
    messages=[{"role": "user", "content": "Plan a day in Lisbon"}],
    model="claude-opus-5-6",
)

print(response.headers.get("request-id"))
message = response.parse()
print(message.content)
```

Here `response.headers.get("request-id")` reads the header. The typed message is still available, because `response.parse()` returns the same object that `messages.create()` would have returned.